A QA tester is preparing mock data for a tool that manages groups in a Claude Enterprise tenant. His placeholders, such as "group1" and "role1", look nothing like real values, and he once pasted a role's identifier where a group's belonged.

The example 200 response of the Claude API's Create RBAC Group endpoint, `POST /v1/organizations/rbac_groups`, gives him realistic forms to copy:

```json
"id": "rbac_group_012rppKaSVsmTo6NqRDXQXNF",
"role_ids": [
  "rbac_role_016J8xVtKpDq3Wy9ZmN2hR4s"
]
```

In that example the group's `id` begins with `rbac_group_`, while the attached role's ID inside `role_ids` begins with `rbac_role_`. Both are strings. Using these forms in his mocks makes the two kinds easy to tell apart on sight. The endpoint is part of the RBAC Groups API, which is available to Claude Enterprise organizations only.